A podcast-summary service wants to try a Claude model that rejected its first Claude API call with "In order to access this model, your organization or workspace must have data retention enabled." The organization's legacy zero data retention (Legacy ZDR) arrangement doesn't cover that model. The team is content to have data retained and is hunting for a request parameter to allow it.

The fix is at the workspace level. Some models require 30-day data retention, and the way to use one with retention is to call it from a workspace where 30-day retention is enabled.

Consider the scope before choosing the workspace. The setting is not limited to the model that demanded it: it covers that workspace's requests to all models. If the service also generates episode titles with a different model from the same workspace, those requests fall under it too.